A `document` block holding a PDF can be counted by Claude's token counting endpoint, `messages/count_tokens`, only when the PDF is base64-encoded, the same rule that applies to images. With a `url` or `file` source, the block triggers an `invalid_request_error`, even though the Messages API accepts both. In Python, the encoding step looks like this:

```python
import base64

with open("/path/to/document.pdf", "rb") as pdf_file:
    pdf_base64 = base64.standard_b64encode(pdf_file.read()).decode("utf-8")
```